**I'm curious about the thinking here. Claude artifacts seemed fine as they were, so why did Anthropic bother making them installable on the desktop?**

Anthropic's explanation is that the way people use artifacts has changed. They started as work outputs to share, like a chart or a webpage. People now treat them as tools for everyday work: Anthropic's examples are a meeting prep page that regularly pulls from calendar and email, and a tracker for the orders that have to ship that day. In its November 24, 2026 announcement of "Install as app" for Claude for Mac and Windows, the company put it this way: "If you rely on a tool for work, it should open like the rest of your apps and remind you when something needs your attention."